Before approving Claude for the product and finance teams, a chief information security officer asks one question: what kinds of company data are people giving it? His staff can only guess from anecdotes.

Cyberhaven integrates with the Claude Compliance API to give enterprise security teams visibility into the data their employees share with Claude. It applies Cyberhaven's data classification engine to chats, files and projects, so customers can adopt Claude while meeting their security and compliance requirements.

Chats, uploaded files and projects are the conversation content that the Compliance API exposes for Claude Enterprise. For Claude Platform, prompts and model responses are not available through the API. In an Enterprise organization, the Primary Owner turns the API on under Organization settings > API, an access key is created, and the team follows the Cyberhaven setup guide.